It's Wednesday, a client demo is tomorrow, and Claude Code has just told Femi, a front-end developer on his company's subscription plan, "You've hit your weekly limit". The reset time in the message falls after the demo, and he is drafting a long chat message trying to find out whom to ask for more capacity.

Claude Code has a command for this. After hitting a session or weekly usage limit, a developer can run it to manage or request usage credits:

```text
/usage-credits
```

This is the route to try instead of `/model`, because session and weekly limits are seat-based usage windows shared across all models, and changing models won't restore access. Usage credits have their own ceiling: if they reach a spend limit the admin set, Femi sees a spend limit message, and the admin can raise it at Organization settings > Usage.